**Preventing unencrypted database connections from a Cowork task**

An unencrypted connection is a possible result when Claude runs `psql` or another PostgreSQL client as a shell command in a Cowork task and the server has outdated encryption. Outdated here means that the server supports only finite field Diffie-Hellman key exchange or DSA keys. Beginning January 4, 2027, other shell commands might simply fail to connect to such a server, while a PostgreSQL client might proceed with no encryption. To stop that fallback, set this value or a stricter one:

```text
sslmode=require
```